To predict whether mid-turn advice will arrive as readable text in Claude Managed Agents (beta), look at how the same advisor model behaves with the Messages API advisor tool (`advisor_20260301`). Plaintext results on that surface mean text content in the session; redacted results there mean the client cannot read the advice. What the client never receives, even from a plaintext advisor, is the advisor's thinking. The plaintext or redacted outcome is fixed by the advisor model's policy.